**Decision guide: your own script or `skill-creator` for tuning an Agent Skill's description**

An Agent Skill's `description` is improved by running labeled eval queries, measuring how often each one invokes the skill (its trigger rate), revising the wording and measuring again. Repeated runs add up quickly: 20 queries run 3 times each make 60 invocations for a single evaluation. Some automation is needed, and there are two routes.

**Use `skill-creator` when you want the whole loop automated.** The `skill-creator` Skill, at https://github.com/anthropics/skills/tree/main/skills/skill-creator, handles the process end-to-end. It splits the eval set, evaluates trigger rates in parallel, proposes description improvements using Claude, and generates a live HTML report that you can watch as it runs.

**Write a script when you want to run the measurements and make the revisions yourself.** The script loops over the queries file, runs each query `RUNS` times, counts the triggers, and outputs `query`, `should_trigger`, `triggers`, `runs` and `trigger_rate` for each query. You supply the detection logic that fits your agent client. Where the client allows it, end a run early once the outcome is clear, which is when the agent has consulted the skill or has started working without it. Early stopping can significantly reduce the time and cost of the full eval set.

**Know how to pick the winner.** Part of the queries, the validation set, is held back from the revision process, while the train set guides the edits. The description to keep is the iteration with the highest validation pass rate, meaning the fraction of validation queries that passed. The last version produced may not be that one, since later iterations can overfit to the train set.